Price changes take a different shape in each industry's operator tooling: entertainment has fee-preserving price moves, telecom has price moves that state the lines affected, and travel has rate moves over date windows. Other operator features include event pacing and hold releases that add real capacity (entertainment), plan mix and protected regulated fees (telecom), an occupancy calendar (travel), and a daily digest with staged restocks and listing fixes (retail). All of these appear, over fictional data, in the example merchant portals of the open-source Claude for commerce blueprint.